Family-tree projects in a genealogy research assistant last for months. After an old bug altered their histories, the developer flagged the affected conversations on `claude-opus-5-6` so the Claude API would discard reasoning that no longer matched. The bug is fixed, and she wants the flag gone.

The flag is `thinking.block_binding.prefix_mismatch_behavior: "drop_block"`, a preserved thinking setting sent with the `thinking-binding-controls-2026-08-01` beta header. A saved conversation still holds the change after the code is fixed, so the history needs cleaning first. Remove the thinking blocks the API drops, which the response's `input_transformations` array lists, and keep the thinking produced since the change.

If nothing else has changed, the conversation then passes with the strict value:

```json
{
  "thinking": {
    "type": "adaptive",
    "block_binding": {
      "prefix_mismatch_behavior": "error"
    }
  }
}
```